Enforcing a network policy, administering sandboxes and deciding containment are three jobs with three owners in the openshell-policy reference for Claude Managed Agents. Enforcement happens per sandbox and outside the agent's process, with each network decision streamed out as an OCSF event; this is the sandbox supervisor. Those events arrive at the host component that also covers lifecycle, policies, the inbox of proposals, hot reload of network rules and a buffered log stream for each sandbox, which is the OpenShell gateway. Whether one policy is contained in another is always decided on the sandbox host by `openshell-prover`.